**Google Cloud (Anthropic managed) URL for count_tokens**

`claude.googleapis.com` is the host for Claude's beta token-counting method on Google Cloud (Anthropic managed). A POST to the full address below counts the tokens in a Claude message without creating it:

```text
https://claude.googleapis.com/v1/projects/$ANTHROPIC_GOOGLE_CLOUD_PROJECT/locations/global/workspaces/$ANTHROPIC_GOOGLE_CLOUD_WORKSPACE_ID/invoke/v1/messages/count_tokens
```

The path carries two caller-specific values. The project follows `projects/`, and the workspace ID follows `workspaces/`. Between them sits `locations/global`, and the address ends with `/invoke/v1/messages/count_tokens`. The Google managed option on Google Cloud uses a different host, `aiplatform.googleapis.com`.